**Q: We've been running on Opus and it's mostly fine. When does it make sense to go up to the top-end model?**

Claude Fable 5.2, the frontier model above Claude Opus 5.5 in cost and capability, fits two situations. The first is the nature of the work: demanding reasoning and long-horizon agentic work. The second is evidence from your evals: you have tested the newest Claude Opus model at higher effort, the setting that trades cost against intelligence, and it still falls short.

If you have only run Opus at its default effort, which is `medium` for Claude Opus 5.5, raise the effort and rerun your evals first. Fable 5.2 also has data retention requirements, so check those before trying it.